# Worked example: a GKE Standard cluster with a private CMA server

An operator is installing Claude Managed Agents (CMA) self-hosted sandboxes with the `cma-sandboxes` Helm chart. The cluster is GKE Standard on kube-dns, the sandbox node pool is private, and the CMA server is reached at a custom base URL on 10.20.0.5, outside the cluster. Egress stays on the default `publicInternet` mode.

She gathers three values:

```sh
gcloud container clusters describe CLUSTER --format 'value(endpoint)'
gcloud container clusters describe CLUSTER --format 'value(addonsConfig.dnsCacheConfig.enabled)'
kubectl -n kube-system get svc kube-dns-upstream -o jsonpath='{.spec.clusterIP}'
```

The first prints 203.0.113.10, the API endpoint. (On EKS, `aws eks describe-cluster --name CLUSTER --query cluster.endpoint` gives a URL, and every address its host name resolves to is listed.) The endpoint is outside the blocked private ranges, so `egress.clusterIsPrivate: true` does not apply and the address goes in `egress.clusterCIDRs` as a `/32` before any session runs. Her pod, service and node ranges are already blocked; one that was not, including nodes with public addresses, would join the list.

The second prints `True`, meaning NodeLocal DNSCache is on. GKE Sandbox does not support the cache's node-level interception, so gVisor pods' queries to the kube-dns ClusterIP would be dropped. She picks `nodeLocalCache` over the default `kubeDns` and over `cloudDns`, which is for Cloud DNS for GKE, as on Autopilot. The third value is the upstream Service that sandboxes will use instead.

Sandboxes dial the CMA server directly for every session, and 10/8 is blocked. The `cidr` form of `egress.cmaServer` opens the path through its own policy, `cma-sandbox-to-server`; the `pods` form does so for an in-cluster server.

```yaml
platform: gke
gke:
  dns: nodeLocalCache
  kubeDnsUpstreamIP: <address kubectl printed>
egress:
  clusterCIDRs:
    - 203.0.113.10/32
  cmaServer:
    cidr: 10.20.0.5/32
    port: 443
```